**When imported memories don't show up in Claude**

Text exported from another AI service and pasted into Claude won't always end up in Claude's memory. For people on the legacy Claude memory experience, one reason is the stage of the feature: memory imports are experimental and remain under active development. A user can check the result by clicking "Manage edits" and can add missing information as an edit. Legacy memory is the version that appears under Settings > Capabilities, or as Generate memory from chat history in the updated layout. Enterprise organizations on that version currently have no import option.